**Reading `file_path` in a TypeScript hook callback**

Reaching a tool argument such as `file_path` inside a TypeScript Claude Agent SDK hook takes two casts. Because the SDK declares `tool_input` as `unknown`, it has to be cast, for example to `Record<string, unknown>`, before its properties are accessible. The callback's `input` is first narrowed to the type for the particular event, which for a hook that runs before tool calls is `PreToolUseHookInput`.

```typescript
const preInput = input as PreToolUseHookInput;
const toolInput = preInput.tool_input as Record<string, unknown>;
const filePath = toolInput?.file_path as string;
```